**Where the browser goes: the reach of a sign-in test for MCP tunnels in Claude Enterprise**

An MCP tunnel gives Claude a route to an MCP server through a tunnel hostname, such as `docs.abc123.tunnel.anthropic.com`. When that server uses OAuth, two parties make calls during sign-in. Claude calls the metadata, the token endpoint, and any dynamic client registration endpoint. The member's browser calls the authorization endpoint, the sign-in URL where the member authenticates.

The browser's part determines where a test can run. Tunnel hostnames accept connections only from Claude, so the browser can't load a sign-in page from one. The authorization endpoint is therefore either public or on a corporate network, and the tester needs a device that can reach it. If the endpoint is `https://sso.example.corp/authorize` and only the corporate network reaches it, the tester's device has to be on that network.

Success has a visible form. Once the member has signed in and approved access, claude.ai lists the connector as connected, which is the evidence that the OAuth setup is correct.

That evidence has a limited scope. Connecting exercises the sign-in, and it doesn't exercise the MCP server's tools. Checking the tools takes a separate step, which is testing the tunnel with a tool call.

Neither test describes security coverage. A tunnel doesn't protect everything, and the security model for MCP tunnels in Claude Enterprise draws the line between what the tunnel protects and what remains. A team that has passed both tests still reads that model to learn where the line falls.